The stack trace in a podcast-transcript editor points at the helper that measures a prompt's size, nowhere near the function that asks Claude Fable 5.2 for a reply. The developer assumes the helper is broken.

The helper is fine. It calls `/v1/messages/count_tokens` before every `/v1/messages` request, and the counting endpoint runs the preserved-thinking check too. That check compares each replayed `thinking` block's `signature` with the `system` prompt, `tools` and earlier messages being sent. When the editor rewrites an earlier turn and `prefix_mismatch_behavior` is `"error"`, the request fails with a 400 saying "The block is bound to a different conversation." An application that counts tokens first meets this 400 at the counting call, before the Messages call is made. The place to look is the code that changed the history, and retrying the same body fails the same way.